`budget_tokens`, the Claude API field for a fixed thinking budget, does not work on Claude Haiku 5.5: a request that sends it returns a 400. The model supports adaptive thinking only, and adaptive thinking is on by default, so a request to Claude Haiku 5.5 needs no `thinking` argument to get it. The Python SDK value for that mode is:

```python
thinking={"type": "adaptive"}
```